**`/voice` in Claude Code**

`/voice [hold|tap|off]` controls voice dictation in Claude Code. The command toggles dictation, or enables it in a specific mode when you name one. The arguments it accepts are `hold`, `tap` and `off`. A Claude.ai account is required to use it.

```
/voice
/voice hold
/voice tap
/voice off
```